Objects such as timeouts, transports and clients that an application hands to `anthropic` Python SDK 1.x must come from `httpx2`, the API-compatible fork of `httpx`. There are two ways to get there. The first is per module: change the imports for the SDK-bound objects. The second covers the whole process at once, mapping `httpx` to `httpx2` and `httpcore` to `httpcore2` with no further edits. That second way is `httpx2.alias_httpx()`, which is reserved for applications and has to precede every import of `httpx` or `httpcore`.